**Q: I start sessions from claude.ai and they run on my laptop through `claude remote-control`. I never choose a mode. Which one do I get?**

You get auto mode if that's your laptop's default. Claude Code 2.1.361 (January 6, 2027) changed sessions that you start on claude.ai and run on your own computer with `claude remote-control` so that they use auto mode under two conditions:

- Auto mode is your computer's default.
- You pick no mode for the session.

Both have to hold for the change to apply. If auto mode is your computer's default and you want a particular session in a different mode, pick that mode when you start it on claude.ai.